**MCP connector plus beta header: the Messages API recipe for tunnels (Python)**

The MCP connector is how a Messages API request reaches Model Context Protocol (MCP) servers exposed through an MCP tunnel, a Claude Platform research preview. The request must carry a beta header: `mcp-client-2026-11-21`, `mcp-client-2026-09-15` or `mcp-client-2025-11-20`. Send it in the workspace where the tunnel was created. In the Python SDK the header value goes in `betas`:

```python
client = anthropic.Anthropic()

response = client.beta.messages.create(
    model="claude-opus-5-6",
    max_tokens=1000,
    messages=[{"role": "user", "content": "Use the hello tool to greet tunnel."}],
    mcp_servers=[
        {
            "type": "url",
            "url": "https://echo.YOUR_TUNNEL_DOMAIN_HERE/mcp",
            "name": "echo",
        }
    ],
    tools=[{"type": "mcp_toolset", "mcp_server_name": "echo"}],
    betas=["mcp-client-2026-11-21"],
)
```